When a quick response counts for more than processing volume, or a user has uploaded a single file, or the file's size and duration are manageable, one Zoom Scribe mode is the suggested fit. The same holds for a browser interface that sends short microphone chunks to approximate a stream. For these cases, the Scribe skill of the partner-built Zoom plugin in anthropics/knowledge-work-plugins says to choose fast mode, which returns immediate JSON from `POST /transcribe`.